A backend engineer named Tomás had a long job still going in his Claude Code session when he tried to restart the tool. Claude Code declined with `Can't restart while work is running in the background`. A moment later he tried to change the session's renderer and got a similar refusal: `Cannot switch renderers while work is running in the background`.

Both messages name the same obstacle. Background work can block two separate actions in Claude Code: restarting, and switching renderers.

A third message looks alike but is worded differently. `Cannot switch renderers in this session` also refuses a renderer switch, but it refers to the session itself and does not mention background work. When Tomás reads a refusal, the ending tells him which case he has hit: work running in the background, or a session in which the renderer cannot be switched.